The text editor tool has exactly one version that Claude Opus 5.6 accepts, `text_editor_20250728`, and it goes by the name `str_replace_based_edit_tool`. Python code coming from Claude Opus 4.1 changes both fields:

```python
# Before
tools = [{"type": "text_editor_20250124", "name": "str_replace_editor"}]

# After
tools = [{"type": "text_editor_20250728", "name": "str_replace_based_edit_tool"}]
```

Code that uses the `undo_edit` command should be removed in the same pass. Projects on `code_execution_20250522` should also consider upgrading to `code_execution_20260521`.